**Sending Claude traffic through localhost:8888 from a Node.js app**

*I run a proxy on my laptop and want `@anthropic-ai/sdk` to use it. Which package do I need, and where does the address go?*

Install version 7 of `undici`, which provides `ProxyAgent`:

```bash
npm install undici@7
```

Build the agent with the proxy URL, then pass it to the Anthropic TypeScript SDK as `dispatcher` inside `fetchOptions`, the object for custom `fetch` options:

```typescript
import Anthropic from "@anthropic-ai/sdk";
import * as undici from "undici";

const proxyAgent = new undici.ProxyAgent("http://localhost:8888");
const client = new Anthropic({
  fetchOptions: {
    dispatcher: proxyAgent
  }
});
```

The version number matters. The SDK uses the built-in `fetch`, and on Node.js 22 and 24 that `fetch` doesn't work with `ProxyAgent` from `undici` 8.